Setting up a bounded weather conversation with Claude Opus 5.6 in Go needs a tool slice, request parameters and an iteration cap. The Claude API's Go SDK combines them in `client.Beta.Messages.NewToolRunner`, which builds the beta tool runner that executes the tools Claude calls. Afterwards, a `for` loop repeats `message, err := runner.NextMessage(ctx)`, deals with any error, and stops once the returned message is `nil`, the signal that the conversation has finished.

```go
runner := client.Beta.Messages.NewToolRunner(
	[]anthropic.BetaTool{getWeather},
	anthropic.BetaToolRunnerParams{
		BetaMessageNewParams: anthropic.BetaMessageNewParams{
			Model:     anthropic.ModelClaudeOpus5_6,
			MaxTokens: 1024,
			Messages: []anthropic.BetaMessageParam{
				anthropic.NewBetaUserMessage(anthropic.NewBetaTextBlock(
					"What's the weather in San Francisco?",
				)),
			},
		},
		MaxIterations: 10,
	},
)
```